A public library's reading-recommendation bot, written in Python, should consult the librarians' themed book lists on every visit without being able to rewrite them. The lists already sit in persistent storage; what remains is wiring them into each new conversation.

With Claude Managed Agents that storage is a memory store (public beta), a collection of small text documents that lasts across sessions. It is attached through `resources` in the call that creates the session:

```python
session = client.beta.sessions.create(
    agent=agent.id,
    environment_id=environment.id,
    resources=[
        {
            "type": "memory_store",
            "memory_store_id": store.id,
            "access": "read_only",
            "instructions": "Librarian book lists. Consult before recommending.",
        }
    ],
)
```

`"read_only"` suits curated lists. The other value, `"read_write"`, is the default and would let the agent change files. `instructions` is optional and can be dropped entirely. Creation is the only moment this works, since stores can't be added to a session afterwards.